An admin who looks for a Claude app to install in GitLab won't find one. For Claude Tag, GitLab access comes from creating a GitLab user for Claude, generating that user's personal access token, and adding the token as a connector, which authenticates GitLab API requests and not git. Those steps don't carry over to GitHub, where access for Claude Tag is configured through a different route, the GitHub App path.